**Letting sandboxed commands use a credential file without reading the real value**

On Linux and WSL, Claude Code can give sandboxed commands a sentinel copy of a credential file and have the sandbox proxy swap in the real value as traffic leaves. Either the entire file is replaced, or only the portions an `extract` regex captures. macOS handles this differently, since file masking there falls back to `deny`. Claude Code 2.1.221 (August 4, 2026) introduced the option as `mode: "mask"`.